Before signing off on a design, the lead developer of a PHP ticketing system for concert venues needs two answers. Can the code reach Claude through whichever cloud a venue group already buys from? And can the planned refund assistant be built on Anthropic's Agent SDK without leaving PHP?

The first answer is yes for three clouds. The official Anthropic PHP SDK (`anthropic-ai/sdk`) has clients for Amazon Bedrock (`Anthropic\Bedrock\MantleClient`), Google Vertex AI (`Anthropic\Vertex\Client`) and Microsoft Foundry (`Anthropic\Foundry\Client`).

The second answer is no: the Agent SDK is not available for PHP. For letting Claude call tools, the PHP SDK does have a beta tool runner at `$client->beta->messages->toolRunner()`. Through at least version 1.22.0, the Bedrock and Foundry clients have no `->beta`, so on those two the refund assistant needs a manual tool loop that the team writes itself.